The Saily MCP server supports the Machine Payment Protocol, abbreviated MPP, and Saily's Claude marketplace listing states its purpose as direct REST-based purchases. Saily is an eSIM store that sells mobile data plans for travel. MPP support is listed in addition to the server's agent checkout flow, which completes purchases using Shared Payment Tokens (SPT) via Stripe's agentic commerce infrastructure.